**How plugin components learn their real paths**

A hook, MCP server or LSP server that a Claude Code plugin starts receives the plugin's locations as exported variables in its process. Written references get resolved too: Claude Code replaces them inside the content of skills, commands and agents, inside the commands of hooks and monitors, and inside the configuration of MCP and LSP servers. The variables handled this way are the plugin path variables, namely `${CLAUDE_PLUGIN_ROOT}`, `${CLAUDE_PLUGIN_DATA}` and `${CLAUDE_PROJECT_DIR}`. A hook command can contain, for example:

```bash
cd "${CLAUDE_PLUGIN_DATA}"
```